**Settings reload, `/doctor` and `/model` checks**

`/doctor` and `/model` are Claude Code commands that gained validation in the 1.0.x series. Since version 1.0.97, `/doctor` validates the syntax of permission rules and suggests corrections. Since version 1.0.111, `/model` validates the model names a user provides. An earlier release, 1.0.90, changed how settings files are handled: edits to them take effect immediately, with no restart required.